**How do I control which hosts Claude Tag sessions can reach, and how do I see what's currently allowed or blocked?**

Use Bundle Domains, the entries on a Bundle that allow or block requests in the sessions that can use it. The beta Claude Tag API puts both operations on one path:

```
POST /v1/organizations/claude_tag/bundles/{bundle_id}/domains
GET  /v1/organizations/claude_tag/bundles/{bundle_id}/domains
```

Create Bundle Domain (`POST`) adds an allow or a block. List Bundle Domains (`GET`) shows the hosts the Bundle allows or blocks, newest first by `created_at`. In an Anthropic-hosted environment, a Bundle Domain does not apply to Claude's fetch tool or to API requests and Git operations on GitHub.